**Our machines set `ANTHROPIC_BASE_URL` to the gateway, so personal credentials can never come into play if the console connection fails. Correct?**

That's mistaken. When Claude Code in the terminal can't use the gateway or base URL from your Enterprise Admin Console, for example because the **Helper script** is missing, it drops your connection. The session then uses the provider and credentials set on the computer. Those can be the developer's own Claude login or API key, even when `ANTHROPIC_BASE_URL` holds your gateway's address.

A computer where nothing sets a provider behaves differently. Claude Code doesn't start there, and it doesn't send prompts to the Anthropic API with the developer's own login or key. Run `/status` in Claude Code to see which setting it couldn't use.